`header_names` is a read-only list of strings on each item that the Anthropic Terraform provider's `anthropic_beta_telemetry_destinations` data source returns. It holds the names of the request headers registered for that telemetry destination. The values of those headers are not included, because header values are write-only and are never returned.